**Q: My screenshots are mostly white space, so I assumed Claude's vision input would be cheap for them. Why are they using so many tokens?**

Claude tokenizes vision inputs by pixel area, at roughly one token per 28×28 patch. Cost therefore scales with resolution and not with information content, and a mostly empty screenshot costs as much as a busy one with the same dimensions. The fix is to downscale images and PDFs to what the task needs before sending them to the Claude API. A safe default is 1280×720, which caps an image near 1,200 tokens. That figure reflects the current formula, so confirm it in Anthropic's Vision documentation when you size a budget around it.